When someone opens Cowork from claude.ai in a browser or on a phone, the work runs in an Anthropic-managed cloud environment rather than on that person's machine. The same holds for a Claude Tag session started in Slack, although a self-hosted runner pool is an alternative place for Claude Tag to run. The Compliance API, whose session endpoints are limited to Claude Enterprise organizations, calls these conversations remote sessions.